**Support reply: "My thread broke when I updated the system prompt"**

Thanks for the logs. Your tutoring app uses message threads, the beta Claude API feature (header `message-threads-2026-08-12`) in which a create request stores the conversation and continue requests send only new messages. You met three 400 errors in sequence, and each has its own cause.

**First attempt: the new prompt on a continue request.** `system` and `tools` are create-only fields. Their presence on a continue request is rejected with a 400 error, and setting them to `null` is rejected too, so the keys must be absent.

**Second attempt: a different `model` on a continue request.** `model` is a fixed field, meaning its value must match the create request. A mismatch produces a 400 error with the code `thread_fingerprint_mismatch`, and the message lists the fields that differ.

A continue request can't make either change. Send the entire conversation from your own copy with `"thread": {"type": "create"}` and the new values.

**Third attempt: the new create request failed with "bound to a different conversation".** On a model with preserved thinking, changing `system` or `tools` invalidates the `thinking` and `redacted_thinking` blocks already in the conversation, and sending them can trigger this error. Strip them from the create request, and keep them out of any replay you send later. The model will answer without that earlier reasoning.

You also asked whether a student could rewind to lesson two by continuing from that older response `id`. That isn't possible, because a thread is append-only and each `id` can be continued once. Always continue from the newest `id`. Rewinding, editing or branching takes a new create request.